EFS, short for Enterprise Frontier Safeguards, affects Compliance API enablement through its terms. When an organization accepts the EFS and Enterprise Data Controls terms, the Compliance API is turned on for it. A Claude Console organization that is linked to a parent organization and lacks EFS has no control to switch on in Claude Console. It asks whoever manages the parent organization to enable the API, or contacts its account team.